**The `mcpServers` key in a Claude Code plugin manifest**

`mcpServers` declares the MCP servers that a Claude Code plugin provides, and it is set in the plugin's manifest, `.claude-plugin/plugin.json`. Its value can be a `.json` file path, an MCP bundle path, an MCP bundle URL, an inline map of server configs keyed by server name, or an array that mixes these shapes. Given a `.json` path, Claude Code reads the file as an `mcpServers` map:

```json
{
  "mcpServers": "./mcp/servers.json"
}
```